# Scenario: rolling out Claude Code to Windows machines on Bedrock

An administrator prepares a group of Windows machines that will run Claude Code 2.1.285 against Bedrock, through a base URL on a non-default port. Three changes from that release (September 29, 2026) shape the setup.

**Limiting the provider.** The team should use Bedrock and nothing else. The administrator uses `allowedProviders`, a managed setting that 2.1.285 added to limit the API providers available to a machine. Bedrock is one of eight choices. The others are the Anthropic API, a custom endpoint, Mantle, Vertex AI, Foundry, Claude Platform on AWS and a Cloud gateway.

**Accounting for the port.** Requests to Bedrock carry a SigV4 signature, the AWS signing scheme, that covers the Host header. The release changed that header to include the port whenever the base URL's port is not the default. Mantle and Claude Platform on AWS requests changed in the same way. The administrator expects to see the host name and the port together in the signed header.

**Moving an `env` entry.** The team's repository sets `SystemDrive` in the `env` block of its project settings. On Windows, that stopped taking effect in 2.1.285. Project and local settings can no longer set these variables:

- `ALLUSERSPROFILE`
- `SystemDrive`
- the `CommonProgramFiles` variables

User settings and managed settings remain valid places for them. The administrator deletes the entry from the repository and adds it to managed settings.